**Q: I'm writing a switch statement over organization roles for the Claude API's beta Organization API. I've assumed there are just admin, developer and user. Is that the full set?**

No, that covers only three of them. `BetaOrganizationRole`, the type that represents a role in the beta Organization API, has nine possible values:

- `"admin"`
- `"billing"`
- `"claude_code_user"`
- `"developer"`
- `"managed"`
- `"membership_admin"`
- `"owner"`
- `"primary_owner"`
- `"user"`

Your switch statement is missing `"billing"`, `"claude_code_user"`, `"managed"`, `"membership_admin"`, `"owner"` and `"primary_owner"`. Some names look alike but are separate values: `"owner"` differs from `"primary_owner"`, `"admin"` from `"membership_admin"`, and `"user"` from `"claude_code_user"`.